# Design note: two Claude Tag connections on one Google Cloud provider

**Goal.** Claude in Claude Tag should read Cloud Storage as a service account and call Pub/Sub as the federated identity, meaning the identity that comes straight from the workload identity pool with IAM roles granted to it directly.

**Approach.** One workload identity provider is enough, because Claude Tag allows the same provider to be connected more than once. The **Service account to act as (optional)** field decides who Claude is on each connection: an email address selects that service account, and a blank field selects the federated identity.

| | Connection A | Connection B |
| :- | :- | :- |
| Service account | `claude@my-project.iam.gserviceaccount.com` | empty |
| Allowed host | `storage.googleapis.com` | the Pub/Sub API host |
| Named after | the service account | the provider's ID, `agents` |

The provider's ID is the last part of its resource name, here `.../providers/agents`.

**Constraint.** Within one access bundle, no two Google Cloud connections may share a host under **Allowed hosts**. A and B can sit in the same bundle only while their host lists stay separate.

**Host rules.** Every entry in **Allowed Google hosts** must be `googleapis.com`, a subdomain of it, or a subdomain of `clients6.google.com`. Google API hosts serve every Google Cloud project, which has to be weighed before choosing them.

**Telling the rows apart.** The **Cloud roles** table has the columns **Role**, **Access bundle**, **Allowed hosts**, **Added**, and **Actions**. Under **Role**, both rows show the connection's name with the provider and a **Google Cloud** chip beneath it. A's entry also names the service account. To drop either connection, use **Remove** under **Actions**.